**Writing a config linter for our Claude Enterprise MCP tunnel. What should it check about route names and route count?**

A route is one line that maps a name to an MCP server's internal URL:

```yaml
docs: http://docs-mcp.example.corp:8080
```

Have the linter reject any name with characters other than lowercase letters, digits, and hyphens. For the count, check both ends. The tunnel stack needs one route at minimum, so an empty set is an error. The upper bound is 100, and it deserves a hard failure: with more than 100 routes the tunnel client can't connect, and none of its routes work, including those that worked before. You can also verify that each URL is `scheme://host:port` with no path.